Time buckets in the legacy Usage and Cost API for Claude Console organizations are the fixed intervals over which data is aggregated, and the API returns each one only after it ends. Results therefore omit the current UTC minute, hour or day. Cost data is daily, which means that a UTC day shows up only once that day is over, and the most recent day can still be incomplete.